Losing a vault credential for good is the risk of replacing it from a `limited` sandbox in Claude Managed Agents (beta). Once a call that archives or deletes the vault or credential succeeds, the old credential is unusable, and that stays true if saving the new one fails. Don't make that call from the sandbox, and issue the calls that save vault credentials from your own machine, CI or servers. A related move applies to Claude API calls from a self-hosted worker, which leave the sandbox when you run the worker on your own infrastructure.